**How a run of `rfq-to-quote` is set up, handed off and saved**

The `rfq-to-quote` skill, Chain 1 of the Claude for Manufacturing plugin, turns an RFQ (request for quote) into a drafted quote over twelve steps. These are its instructions to Claude for starting, delegating and pausing a run.

**1. Find the plant setup first.** Work from the task's own folder and never `cd` into the plugin. Run:

```
python3 -I <this skill's folder>/../../shared/scripts/plant_setup.py find
```

Do its `setup_page_first` step, then read the profile at `profile_path` and any rate at `rates_path`.

**2. Know which skill owns each step.** Three member skills do most of the work. `customer-inquiry-intake` handles steps 1 to 5, `data-consolidate` handles step 6 with its backflush check, and `quote-build` handles steps 9 to 11 using its `hours-ladder.md` reference, finishing with two delimited documents. Step 7, the design step, is run by `rfq-to-quote` itself.

**3. Load the member skill's SKILL.md before its step.** Produce what that skill produces. The skill's stated reason is that a chain pricing from memory of its members loses the hours ladder, the default variance threshold and the outbound check, which are the rules that make the price defensible.

**4. Save every pause.** Put the intake form, which holds the extracted RFQ, on the Open work page, with `open_questions` word for word as sent. Set `paused_at_step` and `waiting_on`, and write the inquiry's line to the page's `## Open inquiries` block.

**5. Resume where the run stopped.** In a new session, bring in the page, read the inquiry's line, open the form from it and continue at `paused_at_step`. The inquiry is never started over.